Adding only the core Anthropic SDK leaves a Java build incomplete for Claude in Microsoft Foundry, because a second, Foundry-specific artifact goes beside it at the same version. With Maven:

```xml
<dependency>
    <groupId>com.anthropic</groupId>
    <artifactId>anthropic-java</artifactId>
    <version>3.27.0</version>
</dependency>
<dependency>
    <groupId>com.anthropic</groupId>
    <artifactId>anthropic-java-foundry</artifactId>
    <version>3.27.0</version>
</dependency>
```

Gradle users declare those same two coordinates in `implementation(...)` lines. The second artifact is `anthropic-java-foundry`.